When the question is which technology directions one company is strongest in, and which patents best represent them, the Patsnap IP Plugin has a skill for the job. That skill directs Claude to confirm both the company and its subsidiaries. It also calls for verifying patent families, with the condition that this happens only where the data permits. Its name in Patsnap's plugin is competitive-patent-analysis.